**My Claude Design prototype of the main screen looks great. Ready to hand to Claude Code, or is something missing?**

Hold off until the less tidy cases are covered. Before the build begins, ask Claude in the conversation for three states of the screen: empty, error and loading. You can request each on a separate artboard, the canvas area that holds one screen, next to the current one.

Then test the extremes of data. Ask how the screen behaves when there is very little to show, and how it copes with far more than you expect. For an approval queue, that might mean a single request in one case and a very long backlog in the other. Settling these first makes the design easier to build from in Claude Code.